**`computer_toolset_20260801`: what it stands in for**

`computer_toolset_20260801` identifies the computer use toolset, and on a Claude model that supports the toolset it takes the place of either of two computer use tool versions:

| Version in the request | Send instead |
|---|---|
| `computer_20251124` | `computer_toolset_20260801` |
| `computer_20250124` | `computer_toolset_20260801` |

Renaming the type doesn't finish the job. Migrating from `computer_20251124` involves further changes, which follow the swap. Confirm that the model supports the toolset before switching, since an unsupported tool type draws a 400 `invalid_request_error` from the Claude API.